**Skip hand-writing the ZDR eligibility code**

Rather than coding Claude Platform's end-customer check for zero data retention (ZDR) yourself, you can hand the job to Claude Code. Confirm that telemetry is on and that Claude Code isn't going through a cloud platform or a Claude apps gateway, since the feature doesn't work otherwise. Keep customer names and Anthropic's eligibility list out of what you paste. After running `claude update`, open the repository that builds your requests and run:

```text
/claude-api customer-zdr-eligibility
```